**Four mistaken beliefs about long tasks on Claude Fable 5.1**

**"A long task needs a step-by-step method in the prompt."** Claude Fable 5.1 handles very long tasks without much guidance on methodology, especially given a clear goal. On complex asynchronous workloads, the useful instruction concerns stopping: the model should not end its turn while work remains.

**"The autonomy prompt has no downside."** The recommended system prompt block that begins "You are operating autonomously." tells the model to proceed without asking about work already requested. It can also reduce how often Claude Fable 5.1 asks for clarification when a request is ambiguous. Whether that is acceptable depends on your tasks, so try it on them.

**"A bare 'summarize this conversation' is enough for compaction."** Compaction condenses a long conversation so that work can continue. Claude Fable 5.1 responds well when it is told explicitly what the summary must retain. Server-side compaction already gives that direction. An application that compacts in its own code should put it in the summarization prompt.

**"A good summary shortens both speakers equally."** The recommended client-side summarization prompt says otherwise:

```text
Weight the two voices differently: keep what the user said, asked for, shared, or established carefully and close to their own words; your own explanations and reasoning can be condensed much further, to what they concluded or produced — as long as nothing in the six items above is dropped.
```

Those six items are problems and their handling, options considered, exact decisions and constraints, the current state, open matters, and hard-to-reconstruct details. They must be complete even when that makes the summary longer, and only the remaining material is kept concise.